**Q: My loop over the agent's response finishes fine, then I call `rewind_files()` on the next line and get "ProcessTransport is not ready for writing". What is it complaining about?**

The connection is already closed. In the Claude Agent SDK, the connection to the CLI process closes when your loop over the response completes, so a later call to `rewind_files()` (Python) or `rewindFiles()` (TypeScript) fails. Rewinding after the stream completes requires resuming the session. Resume with an empty prompt, which opens the connection, and rewind on the new query. In Python, using the session ID and checkpoint UUID saved from the first run:

```python
async with ClaudeSDKClient(
    ClaudeAgentOptions(enable_file_checkpointing=True, resume=session_id)
) as client:
    await client.query("")
    async for message in client.receive_response():
        await client.rewind_files(checkpoint_id)
        break
```